# Code review: `server.json` for an email server in the MCP Registry

**Change:** publish an email server to the MCP Registry (in preview, so breaking changes or data resets may occur before general availability) as both a hosted endpoint and an npm package, with an API key header for the endpoint.

**Comment 1: location of `headers`.** The draft put `headers` at the top of the file, beside `version`. Please move it into the `remotes` entry, so it sits with that entry's `type` and `url`.

**Comment 2: shape of `headers`.** The draft used one object. The property is an array of header objects, and the Registry's example gives its header four fields: `name`, `description`, `isRequired` and `isSecret`.

**Comment 3: flags.** Only `isRequired` was set. The Registry's `X-API-Key` example sets `isRequired` and `isSecret` to `true` together, so follow that for this key.

**Comment 4: transports.** The npm entry had `type` written directly on it, copied from the remote entry. A direct `type` is how a `remotes` entry names its transport (`"streamable-http"`). The npm package nests it as `"transport": {"type": "stdio"}`, alongside `registryType`, `identifier` and `version`.

With the comments applied, `remotes` and `packages` are two top-level arrays:

```json
{
  "$schema": "https://static.modelcontextprotocol.io/schemas/2025-12-11/server.schema.json",
  "name": "io.github.username/email-integration-mcp",
  "title": "Email Integration",
  "description": "Send emails and manage email accounts",
  "version": "1.0.0",
  "remotes": [
    {
      "type": "streamable-http",
      "url": "https://email.example.com/mcp",
      "headers": [
        {
          "name": "X-API-Key",
          "description": "API key for authentication",
          "isRequired": true,
          "isSecret": true
        }
      ]
    }
  ],
  "packages": [
    {
      "registryType": "npm",
      "identifier": "@example/email-integration-mcp",
      "version": "1.0.0",
      "transport": {
        "type": "stdio"
      }
    }
  ]
}
```

Before publishing, confirm that `https://email.example.com/mcp` is publicly accessible, which the Registry requires of a remote server.